Search result content blocks, which enable natural citations for retrieval-augmented generation (RAG) applications, launched in beta on July 3, 2025. During the beta they were enabled with the header `search-results-2025-06-09`. On August 8, 2025 the feature left beta on the Claude API and Vertex AI, and the header stopped being required on those two platforms.